**Three dated beta headers in our client config. Keep or delete?**

*Inherited code sends `effort-2025-11-24`, `fine-grained-tool-streaming-2025-05-14` and `interleaved-thinking-2025-05-14`. Nobody remembers why. We're changing Claude models soon.*

Let the target model decide. All three are examples of beta headers that `/claude-api migrate` removes during its beta header cleanup, on the condition that the model you are migrating to doesn't require them. The subcommand is part of the `claude-api` skill bundled with Claude Code, and you can start it like this:

```text
/claude-api migrate this project to the latest Claude Opus model
```

Those three headers are examples, not the complete list, so other beta headers that the target model doesn't require are covered too. The skill states why it makes each change.